**Where the `anthropic-beta` header values come from when listing vault credentials**

Three inputs can contribute to the `anthropic-beta` header when the Anthropic Terraform provider (public beta) lists the credentials in a vault. The first is `managed-agents-2026-04-01`, which is sent every time and need not be configured. The second is the `betas` value set on the provider itself. For anything beyond those two, the `anthropic_beta_vault_credentials` data source accepts its own optional list of strings, also named `betas`.

```hcl
data "anthropic_beta_vault_credentials" "with_betas" {
  vault_id = var.vault_id
  betas    = var.more_betas
}
```